**Apps under the Claude Enterprise IP allowlist**

Coverage of the beta Claude Enterprise IP allowlist, which admits users only from listed IP ranges, includes these apps:

- Claude in a browser, the desktop apps, and the mobile apps
- Claude Code, when users sign in with their Claude account
- Claude in Chrome, the Office add-ins, Cowork, and Remote Tools

Connectors and artifacts in these apps are included, apart from artifacts that a user shared outside the organization. Three products aren't covered: Claude Design, Claude in Slack, and Claude Academy.